**Q: Why would a newsletter writer need my calendar? What does the internal-comms skill want from it?**

The calendar is a way to spot big events. Anthropic's company newsletter guide, part of the internal-comms skill in the anthropics/skills repository, tells Claude to check whether there were meetings with large attendee lists. It singles out things like All-Hands meetings and big company announcements. The guide also points to attachments: if documents were attached to those meetings, it says "those are great links to include." This applies when Claude has access to a calendar tool, which is one of the tools the guide asks it to try when writing a company-wide update.